**Q: I have a feature idea for MCP with a long explanation of why it matters, and I'd like to see whether others agree. Where does that belong?**

GitHub Discussions suits it. Under SEP-994 (created 2025-07-17), the Model Context Protocol (MCP) project uses GitHub Discussions for structured, long-form conversation, and feature requests that come with context and rationale are one of the listed uses.

The other listed uses are project roadmap planning, announcements and release communications, and community polls and consensus-building. That last item matches your wish to gauge agreement. Discussions is therefore also the place to follow roadmap planning and read release announcements from the project.